Priya coordinates volunteers for a food bank. A colleague connected her Claude Desktop to a scheduling agent that runs elsewhere, but when she types a question, the chat window answers by itself and the agent never sees it.

The connection is the TypeScript MCP server quickstart for Claude Managed Agents (`managed-agents/mcp-server-typescript` in anthropics/claude-quickstarts). Its `skill.md` warns that, without guidance, the frontend Claude, meaning the one she types to, will try to answer the user itself instead of relaying to the backend Managed Agent.

The recommended fix is "relay mode", a block of text placed in a Project's custom instructions. It opens, "You are a frontend for a backend Managed Agent reached through the `managed-agents` MCP tools," and includes, "Do not answer from your own knowledge, and do not paraphrase the backend's reply." Priya pastes the block into her Project and chats from there.